A quick thank-you and a request to review a codebase get different treatment in Anthropic's Python orchestration mode example, a Claude API agent on `claude-opus-5-6` with a session switch for subagent fan-out. With the mode active, the model is instructed to handle the conversational or trivial turn solo. The substantive request is meant to be divided the way the problem naturally divides, not stretched to the largest fan-out permitted, and sent through the Workflow tool.